**Q: How do Kikoff's engineers describe the division of labor between people and Claude Tag?**

Alex Dejeu, engineering manager at the fintech startup Kikoff, framed it as a matter of context and outcomes. Anthropic's "The Claude Tag guide for startups" quotes Dejeu on Claude Tag, which serves as first responder in Kikoff's triage channels: "I'm always hyped when Claude catches an issue before a monitor or human does. One person can only personally manage so much context, Claude Tag helps us organize and own some context, and we manage the outcomes." In Dejeu's account, Claude Tag helps carry some of the context while the team manages the outcomes.